A marketer who wants Claude to work with data from Google Ads, TikTok Ads, LinkedIn Ads or Meta Ads on Facebook and Instagram can find a plugin for that in the Claude marketplace. The same plugin names Google Analytics 4 (GA4), Search Console, Shopify and HubSpot, and claims more than 150 further platforms beyond these. It spans pay-per-click (PPC) and paid social advertising, search engine optimization (SEO), organic social, ad analytics and marketing reports. The plugin is called Supermetrics Ads & Marketing Analytics.